**Q: I'm pretty new to Claude and I keep needing to look up clinical studies. Is there some add-on that lets Claude reach the trial registry directly?**

Yes. The Claude marketplace on claude.com has a listing titled "Clinical Trials", with the short description "Access ClinicalTrials.gov data". It is the Clinical Trials Connector, and what it does is give Claude access to ClinicalTrials.gov, a registry of clinical studies. Look for the shorter name, "Clinical Trials", when browsing the marketplace, since that is the title the listing carries. The listing page includes an "Add to Claude" link.